Yusuf is a blind site reliability engineer who tunes his tools carefully. Claude Code already gives him plain, linear output, and he wants to test whether his speech software follows new text better when the cursor rests briefly at the left edge of a line before that line is written.

Claude Code has an environment variable for this, `CLAUDE_AX_PREPARK_MS`. When it is set, it controls how many milliseconds Claude Code holds the terminal cursor at the start of the current line before writing a new or changed line. It works in screen reader mode, the opt-in interface for tools such as VoiceOver and NVDA, and it requires Claude Code v2.1.233 or later.

Yusuf picks 100 milliseconds as his own first trial in Zsh:

```bash
export CLAUDE_AX_PREPARK_MS=100
claude --ax-screen-reader
```